The `initialize` request is where a Model Context Protocol (MCP) client advertises extension support in the design of SEP-2133, the extensions proposal created 2025-01-21. The `extensions` map goes inside `params.capabilities`, next to core capabilities such as `roots`. This example uses protocol version `2025-06-18` and declares the `io.modelcontextprotocol/ui` extension:

```json
{
  "jsonrpc": "2.0",
  "id": 1,
  "method": "initialize",
  "params": {
    "protocolVersion": "2025-06-18",
    "capabilities": {
      "roots": {
        "listChanged": true
      },
      "extensions": {
        "io.modelcontextprotocol/ui": {
          "mimeTypes": ["text/html;profile=mcp-app"]
        }
      }
    },
    "clientInfo": {
      "name": "ExampleClient",
      "version": "1.0.0"
    }
  }
}
```